`message(BookList.class)` is the typed form of the `message` call on `MessageAccumulator`, the Anthropic Java SDK helper that builds a final Claude message from stream events. It applies to structured output: given the class, it returns the typed message once streaming is done. `BookList` is the example class here.

```java
try (StreamResponse<RawMessageStreamEvent> streamResponse = client.messages().createStreaming(params)) {
    streamResponse.stream().forEach(accumulator::accumulate);
}
var typedMessage = accumulator.message(BookList.class);
```